**Renaming a memory with a precondition: does it check the new path?**

It doesn't. In the beta Memories API for Claude Managed Agents memory stores, a `BetaManagedAgentsPrecondition` (the optional condition that must hold for an update to apply) asserts the current state of the memory you are updating. That stays true when the update changes `path`.

Suppose you move a memory to `/notes/todo.md` and include a `content_sha256` precondition, currently the only supported variant. The hash is compared with that memory's current content. It says nothing about the destination path. A path already used by, or overlapping, another memory is reported separately, as a `memory_path_conflict_error`.